A prefix tells the two identifiers apart when deleting a Claude Tag Bundle credential. A string starting with `capp_` identifies a Bundle and belongs in the `bundle_id` slot after `/bundles/`, while a string starting with `apc_` identifies a credential and belongs in the `credential_id` slot after `/credentials/`. Both are path parameters of Delete Bundle Credential, the beta Claude API endpoint at `/v1/organizations/claude_tag/bundles/{bundle_id}/credentials/{credential_id}`.